Triggering improved on 5 out of 6 public skills, according to a result Anthropic reported in March 2026. Triggering here means an Agent Skill firing at the right time. The figure came from Anthropic's document-creation skills, after the company ran them through a feature that compares a description with sample prompts and proposes edits. That feature is the description tuning in skill-creator.